**I assumed the StockPilot workshop sets Claude Code up to keep explanations minimal and just write code. So there's not much point asking it why an eval failed?**

That assumption is mistaken. The `.claude/CLAUDE.md` file in the StockPilot workshop, an exercise from Code with Claude 2026 in decomposing an inventory agent, says of requests to explain something: "This is where you add the most value — be generous." It lists what that means. Claude Code should go through transcripts line by line, count tool calls by name and compute token costs. It should also set the relevant part of the before-agent's prompt (the original agent's prompt) beside the matching skill file and compare them. Finally, it should connect the specific failure the learner is looking at to the general principle behind it.